Hannah is planning an unattended job that will adjust the settings of every identity provider her university lab trusts in its Anthropic organization. She wants to know whether any of them could need a person to step in.

Some might. The job would call Update Federation Issuer, the beta Claude API endpoint `POST /v1/organizations/federation_issuers/{federation_issuer_id}`, which partially updates a federation issuer (a registered external OIDC identity provider). The call needs an OAuth access token with the `org:admin` scope and refuses Admin API keys. There is a further condition tied to the federation rules that an issuer backs. When an issuer backs a rule whose scope is something other than `workspace:developer` or `workspace:inference`, updating it may require a Console session.

Hannah sorts her issuers by the scopes of their rules. Those backing any other scope go on a separate list, and she plans to have a Console session ready for them.